Rocket, which generates new websites from a prompt using Claude, was building a site-revamp feature at the time of Anthropic's case study. A user would input a URL and specify constraints, and the system would rebuild the site accordingly. Example constraints include keeping the SEO intact while redesigning the visuals, or preserving the copy while updating the layout. The work began after users asked whether Rocket could also revamp their existing websites.